After reorganizing his repositories, Viktor finds that git has lost track of a working directory that one of his old Claude Code tasks used. He deletes the task, the row quietly returns, and nothing explains why.

Claude Code v2.1.211 changed both parts of this in agent view, the research-preview screen opened with `claude agents` for managing background sessions. Deleting a session whose worktree git no longer recognizes began succeeding, where every earlier attempt was refused. The delete left the worktree directory on disk and named its path, so Viktor knows where the files still are. For deletes that were still refused, the session's row began showing the reason, including the underlying git error when the worktree couldn't be removed, instead of silently reappearing.